**Screening member uploads: before storage or after?**

*I assumed we could only audit claude.ai uploads once they were already saved. Our admin says Inference hooks changed that. True?*

Your admin is right, within limits. As of December 4, 2026, File checks for Inference hooks were in beta for Claude Enterprise organizations. With File checks, your organization's AI security server makes an allow-or-deny decision on a file that a member uploads on claude.ai, and the decision comes before the file is stored.

Keep two conditions in mind. The checks cover some of the files that members upload, so don't design your process as if every upload passes through your server. The feature was also a beta, offered to Claude Enterprise organizations.